A JWT stamped as issued 10 seconds ahead of Anthropic's clock still passes the time check in Claude Platform's Workload Identity Federation, while one stamped five minutes ahead does not. The difference is a 30-second leeway for clock skew, applied to `exp`, `nbf` and `iat`. Outside that allowance, the issue time may not lie in the future and the expiry must lie there. The token has to carry both of those claims, `iat` and `exp`.